The three data categories of Enterprise Frontier Safeguards (EFS, in beta) each have different readers. Sealed Safety Data, made of encrypted prompts, responses, and model reasoning, is unreadable to your team. Transcripts are prompt and response copies written for your team to read, and Anthropic's identities can't read them in your bucket. Safety Correspondence covers Safety Cases, Safety Notices, and your Safety Case Responses, and it's readable by your team and by Anthropic.